**Workspace ID in Console links to Managed Agents sessions**

The workspace ID fills the `{workspace}` slot of `https://platform.claude.com/workspaces/{workspace}/agents/sessions/{session_id}` whenever a Claude Managed Agents session lives outside the organization's Default workspace. It cannot be skipped, because the Anthropic Console has no session route that works without a workspace. It also cannot be read from the API's session response, which carries no workspace field. Two places can supply it: the URL bar while the Console is open, or a configuration value that the application stores next to its API key.